Rafael disagrees with the risk rating that his team's automated assessment gave his pull request. He keeps asking for it again without changing any code, and by now the same answer comes back each time.

The assessment is a custom classifier in Claude Approvals, the GitHub check that reports who still has to approve a pull request. Rafael has been posting:

```
@claude approvals rerun repo/change_risk
```

After three answers on the same diff, a custom classifier normally repeats its last answer when someone reruns it. Rafael's diff already has three answers, so further comments are unlikely to bring a new one.

To let the classifier run again, he pushes a commit that changes the diff. He should expect two side effects: each run is billed, and after a push that changes the diff, earlier approvals can stop counting.